Five different messages can come back when Anthropic's Compliance API cannot serve a tool-generated file, and all five lead to the same action, a lookup of the originating chat. Two of them, `File content not found` and `Generated file content not found`, belong to the content endpoint. Another two, `Chat conversation not found` and `File not found`, can come from the content endpoint or the metadata endpoint. The endpoint, the ID's form and the missing piece determine the wording, while the status stays 404 and the type stays `not_found_error`. The fifth message, from the metadata endpoint, is `Generated file not found`.